**Q: A mounted repo is just data for the agent to work on, right? I assumed any skills in it get vetted before loading.**

Both assumptions are wrong for Claude Managed Agents (beta). Skills in a GitHub repository's `.claude/skills` directory are instructions to the agent, which puts the mounted repository inside your agent's trust boundary. Whoever can get a commit in can add a skill or alter an existing one. That includes a contributor, a merged external pull request, or a compromised dependency. The platform has no review step for these skills and loads them when the session starts. Session tools such as `bash` and `web_fetch` then give those instructions real reach.